**Q: If the IRB has approved our protocol, I assume we can begin enrolling while the consent form is still under review. Does the NIH/FDA protocol template allow that?**

It does not. The NIH/FDA clinical trial protocol template in Anthropic's clinical-trial-protocol skill offers two example compliance statements, and both contain the same sentence: "Approval of both the protocol and the consent form must be obtained before any participant is enrolled." The approval comes from the Institutional Review Board (IRB), which receives the protocol, informed consent form(s), recruitment materials and all participant materials. Later changes follow the same order. Whichever statement is chosen, any amendment to the protocol requires IRB review and approval before the changes are implemented in the study.